Everything said during one eval case of a Claude app, from the system prompt to the final answer, is stored together as an ordered JSON list. Each item carries a `role` and `content`, and may add `thinking`, `name` or `attachments`. A runner picks the role from a fixed set of five: `system`, `user`, `assistant`, `tool_call` or `tool_result`. In the `/claude-api build-eval` layout, this list is the trace, and it is written to `traces/<id>_rep<k>.json`, with the case id and repetition number in the filename.